Quality reviewers at a furniture retailer sample past delivery-scheduling chats every Friday. The export script behind this makes a single request for the chats and a single request per transcript, and it treats each response as complete.

That assumption needs fixing. In Claude Managed Agents (beta, `anthropic-beta: managed-agents-2026-04-01`), each chat is a session, and its messages are events. Two of the three read calls are paginated:

```http
GET /v1/sessions
GET /v1/sessions/{session_id}
GET /v1/sessions/{session_id}/events
```

ListSessions, the first line, returns sessions in pages. GetSession, the second, returns the details of one session. ListEvents, the third, lists that session's events and is paginated too. The script has to work through all pages of both lists. In Python these are `client.beta.sessions.list`, `client.beta.sessions.retrieve` and `client.beta.sessions.events.list`.